**MCP as a stateless protocol**

In specification version `2026-07-28`, the Model Context Protocol (MCP) is a stateless protocol. Every request is self-contained and carries its own protocol version and capabilities, where capabilities are the features that a party declares it supports. Supplying these values is the job of the MCP client, the component that a host application creates to talk to a server. The client attaches them to each request it sends, not only to the first one.